An event planner asked Claude to tidy up next week's schedule, stepped away, and came back to find invitations already sent. She had expected to review each one.

She was working in "Automatically approve" mode. In that mode, the write actions of Claude's Microsoft 365 connector, such as sending email or changing calendar events, can run without Claude asking first. Two things bring the question back: an automated check flags the action as risky, or the user's organization requires approval. The check can miss risky actions, so it is no substitute for her own review.

To approve these actions herself, she can use Manual instead of "Automatically approve," or set the tool's permission to "Always ask" if that option is available. This behavior applies whether the connected Microsoft account is a work or school account or a personal one.